Tokens issued under the Claude API's fallback credit beta don't all carry a credit. One that exists only because the refused request produced partial output, with no tokens read from the cache, allows the retry to continue that output and credits nothing. The chain can also extend past one attempt: if the retry on the fallback model is refused as well, that second refusal can return a new token.